A houseplant-care chat rebuilds its history from a list of block types that it recognizes and silently discards the rest. Now and then the next Claude API request fails with a 400 error saying that blocks "cannot be modified".

When Claude reasons before answering, the response can carry two kinds of thinking content: `thinking` blocks and `redacted_thinking` blocks. The app's list included only the first kind. Editing or reordering a block, or dropping one from a run of blocks, triggers the error in any assistant turn, even though the message says `latest`.

The fix is to send each assistant turn back exactly as it came, with both kinds included. Store every signature whole. When streaming, build the message with the SDK's helper so that the `signature_delta` event is kept. A `thinking` block with no summary text is still valid if it has a signature.